**I set our service account's role to `admin`, so why can't the federated token list organization members?** *The rule still says `workspace:developer`. I assumed the role would carry over.*

It doesn't carry over. With Workload Identity Federation, the federation rule's `oauth_scope` caps the token below the service account's role. A `workspace:developer` rule on an account with `organization_role=admin` produces a token limited to Claude API access in the rule's workspace. Organization members belong to the Admin API, which lies outside that scope.

Admin API access takes both pieces: a rule whose `oauth_scope` is `org:admin`, and a target service account whose role is `admin`. That pairing gives full Admin API access, such as members, invites, workspaces and API keys, apart from a few requests.